**Q: Trying to do a column selection with `Ctrl+V` in Claude Code's vim mode and it won't start. What am I doing wrong?**

Nothing: block-wise visual mode via `Ctrl+V` isn't supported in Claude Code's vim editor mode. You have two kinds of visual selection instead. From NORMAL mode, `v` begins a character-wise selection and `V` begins a line-wise one.

Once you're selecting, any motion extends the selection, and an operator acts on the selected text directly. For instance, `v` then `e` stretches the selection to the end of the word, and `d` deletes it.

The same two keys do double duty inside visual mode: `v` and `V` toggle between character-wise and line-wise selection, or exit. `Esc` also returns you to NORMAL mode.